**Success shapes of `text_editor_code_execution_tool_result`**

The Claude Messages API defines three non-error result types for the text editor code execution tool. `text_editor_code_execution_view_result` holds a `content` string, a `file_type` of `"text"`, `"image"`, or `"pdf"`, and `num_lines`, `start_line`, and `total_lines`, each a number or null. `text_editor_code_execution_create_result` holds one boolean, `is_file_update`. `text_editor_code_execution_str_replace_result` holds `lines` (an array of strings or null) and the nullable numbers `new_lines`, `new_start`, `old_lines`, and `old_start`.

```json
{"type": "text_editor_code_execution_create_result", "is_file_update": false}
```